# How to move a team to bearer tokens for Claude on Amazon Bedrock

A bearer token replaces AWS credentials when authenticating to Bedrock. Companies find it useful when a team needs Claude on the `bedrock-runtime` endpoint but shouldn't have to look after AWS credentials, IAM roles or account-level permissions. These steps cover a team with C# and Go services.

**1. Try the token from a terminal.** The `ant` CLI takes it from `AWS_BEARER_TOKEN_BEDROCK`, and `ANTHROPIC_BEDROCK_REGION` directs the request to Bedrock:

```bash
AWS_BEARER_TOKEN_BEDROCK="your-bearer-token" \
  ANTHROPIC_BEDROCK_REGION=us-west-2 \
  ant messages create \
    --model us.anthropic.claude-opus-5-6 \
    --max-tokens 1024 \
    --message '{role: user, content: "Hello!"}'
```

Leave `ANTHROPIC_API_KEY`, `ANTHROPIC_AUTH_TOKEN`, `ant` profiles, Workload Identity Federation variables and other cloud platforms' settings unset, because they take precedence over the region. Claude Opus 5.6 is a Covered Model, so meet its data retention requirement first.

**2. Decide how services receive the token.** The Anthropic SDK reads the same `AWS_BEARER_TOKEN_BEDROCK` variable whenever it resolves credentials from the environment. Alternatively, hand the token straight to the client, as the next steps do.

**3. Configure C#.** Token and region go into a credentials object:

```csharp
using Anthropic.Bedrock;

var client = new AnthropicBedrockClient(
    new AnthropicBedrockApiTokenCredentials
    {
        BearerToken = "your-bearer-token",
        Region = "us-west-2",
    }
);
```

**4. Configure Go.** The token is wrapped in a provider on an AWS config:

```go
import (
	"github.com/anthropics/anthropic-sdk-go"
	"github.com/anthropics/anthropic-sdk-go/bedrock"
	"github.com/aws/aws-sdk-go-v2/aws"
)
// ...
	cfg := aws.Config{
		Region:                  "us-west-2",
		BearerAuthTokenProvider: bedrock.NewStaticBearerTokenProvider("your-bearer-token"),
	}
	client := anthropic.NewClient(bedrock.WithConfig(cfg))
```

**5. Check the model number.** Services that call models numbered 4.6 or lower should stay pinned to an SDK version that predates API version `2026-10-21`.